**My error matcher for "this organization" never fires on Google Cloud**

*We string-match Claude fallback credit errors. The wrong-organization branch works on the Claude API, but not on Claude Models on Google Cloud (Google managed).*

The wording differs there. On Claude Models on Google Cloud (Google managed) and on Amazon Bedrock, the message ends with `this account`, so add a second string to your matcher:

```text
fallback_credit_token: does not belong to this account
```

It is the same 400 `invalid_request_error`, and both strings can share one branch because the remedy is identical: send the retry with the credentials that the refused request used. Those two platforms have no workspaces and bind the credit token from a refusal to your caller identity. Fallback credit is in beta on both.